**Making Claude's reply match a schema**

Suppose a support tool sorts incoming tickets and expects each result to hold a category and an urgency flag. The developer describes those fields in a JSON schema and attaches the schema to the Claude request, and the response then conforms to it. Claude Platform calls this capability structured outputs. Its status is stable, and the schema that governs the reply travels with the request itself.